**Q: I set `cache_control` on my Claude API requests, but some of them miss the cache and I can't see why. I've been comparing payloads by eye for an hour. Is there anything better?**

Yes, Claude Platform has a feature for this called cache diagnostics. Its purpose is to let you find out why a request missed the prompt cache, which is the cache that `cache_control` governs. Anthropic's cache diagnostics documentation explains how to use it, and you should check there whether a beta header is needed. The prompt caching documentation is a useful companion, since it covers what invalidates the cache and how the timing of concurrent requests comes into play.